The security-audit script at a cruise line has grown a small key ring, with separate credentials for Claude user lists and for Claude add-ons. Its maintainer wants a single credential that can look and cannot change anything.

Claude Platform has a read-only scope meant for security-audit integrations: `read:org_audit`. A key with it can call every `GET` endpoint of the Plugins API, including archive downloads, along with the read endpoints of User management and the Compliance API. It cannot write, and it cannot validate marketplaces (the containers that hold plugins).

Read-only still reaches far. The same key can download the files of plugins in members' personal marketplaces, so it should not be shared or checked into source control.

The Plugins API is limited to Claude Enterprise organizations, excluding those with HIPAA readiness enabled; Claude Console organizations cannot use it.